**I run security at my company and keep getting agent proposals I have no precedent for. I assume most CISOs already have a playbook and I'm just behind?**

According to Anthropic, that assumption is off. Introducing its on-demand webinar "Secure the Advantage: A CISO's Guide to Agentic AI", Anthropic says that CISOs (chief information security officers) are being asked to approve agentic AI use cases "that didn't exist six months ago". Anthropic adds that they often do so without three things: a governance playbook, a risk model, or a peer benchmark to work from. Agentic AI here means systems able to take actions on their own. The webinar, led by Anthropic's Deputy CISO Jason Clinton, offers a working framework for these decisions.